A bot that records meeting video with the Zoom Meeting SDK for Linux first joins the meeting, then starts raw recording, and subscribes to video and audio after both steps are done. That order comes from the recording-bot scenario in the Zoom plugin's Meeting SDK Linux scenarios guide, part of a partner-built plugin in anthropics/knowledge-work-plugins. Frames then arrive as `YUVRawDataI420` pointers in an overridden callback:

```cpp
void onRawDataFrameReceived(YUVRawDataI420* data) override
```

The class holding this override is called `VideoRecorderDelegate` in the example, and it inherits from `IZoomSDKRendererDelegate`.